The `routes` key in the config of mcp-proxy, Anthropic's proxy for MCP tunnels, is a flat map and not a list. Each key is a subdomain and each value is the URL of the upstream MCP server that receives requests for it. Multiple routes can be kept in the map, as in this pairing of the two examples from the `/create-docker-mcp-tunnel` command:

```yaml
routes:
  echo: http://hello-mcp:9000
  wiki: http://wiki-mcp.internal:8080
```